**The four design principles for MCP Apps**

Anthropic's design guidelines for MCP Apps, the interactive interfaces shown within Claude conversations, name four principles:

- **Conversational**: fit naturally into dialogue and don't force users to learn new interaction patterns.
- **Contextual**: use the arguments Claude passes to your tool to inform what you display and when.
- **Integrated**: inherit styling and conventions from the containing environment.
- **Adaptive**: handle variable sizing, mobile viewports, and diverse accessibility needs gracefully.

All four follow from designing the app as an extension of the conversation.